**My hook injects an API token into Claude's commands. Will that keep working in auto mode?**

It may stop working. In Claude Code auto mode, a classifier reviews actions in place of you, and with server-side classifier review the server does that checking as part of the session's model requests. From February 16, 2027, an action may not run if a hook adds a secret to it, for example in a flag, a header, or a URL.

For a Bash command that reads no variables, the hook can set the secret as a variable in front of the command instead, as in `GH_TOKEN=<token> gh pr list`. For any other kind of action, or if that form still doesn't run, switch to a different permission mode.